An in-house attorney asks for a privacy read on a new feature and adds that she plans to post it to a company-wide mailing list. Before any output appears, she gets a question about who will see it. That behavior is written into the use-case-triage skill of the privacy-legal plugin in Anthropic's anthropics/claude-for-legal repository. The skill tells Claude to run a destination check before producing output: if the user has named a destination, such as a channel, a distribution list, a counterparty or "everyone", Claude is to ask whether it is inside the privilege circle, meaning the group that can receive the output without losing privilege protection. According to the skill, public channels, company-wide lists, counterparty or opposing counsel, vendors, and clients (for work product) waive the protection. Her mailing list is among those cases.